**Where Claude OpenTelemetry traces can go**

OpenTelemetry (OTel) is a vendor-neutral tracing standard. In it, a trace is the full record of one request through a system, and a span is one step inside that trace, such as a model request or a tool use. The Claude API and the Anthropic SDK both produce OTel spans, and those spans travel over the OpenTelemetry Protocol, abbreviated OTLP.

The destination rule is short: any platform that accepts OTLP can receive Claude traces. Anthropic also names 19 partner platforms, and the names serve as examples rather than as a list of permitted destinations:

1. Amazon CloudWatch Omni
2. Arize AI
3. Braintrust
4. Databricks
5. Datadog
6. Dynatrace
7. Elastic
8. Grafana Cloud
9. Honeycomb
10. Langfuse
11. LangSmith
12. Mixpanel
13. New Relic
14. PostHog
15. Pydantic Logfire
16. Raindrop
17. Sentry
18. Snowflake
19. Splunk

Each partner comes with its own one-line positioning. Amazon CloudWatch Omni, first in the alphabet, is offered as a place to build, observe, evaluate, and optimize agents, and it takes Claude traces over OTLP. Mixpanel has a different emphasis: it receives Claude OTel traces tied to the users of the application.

A student who meets an observability product that is absent from the 19 names should ask one question about it: does it accept OTLP? A yes means that Claude traces can be sent there, partner or not.